**The `is_error` field in bash tool results**

`is_error` is a field on a `tool_result` block, the block an application uses to send output back to Claude over the Claude API. Setting it to `true` marks the tool call as failed. It applies to Claude's bash tool (`bash_20250124`), a client tool whose commands run in a shell session that the application owns. When a requested command fails, or the session itself breaks, the application puts the error message in the `content` of the `tool_result` and sets `is_error` to `true`.